**Q: I'm fairly new to building agents on Claude. A colleague told me that Anthropic's mid-conversation system messages exist mainly so you don't pay to reprocess a long conversation when the instructions change. Did she get that right?**

She did. Anthropic's changelog entry "Change instructions mid-conversation and keep your cache" starts from the observation that instructions sometimes change partway through a long session. A mid-conversation system message is a message with `role: "system"` placed inside the `messages` array after a user turn, subject to placement rules. According to the entry, prompt cache hits are preserved when you send one, and the result is that "an agent gets new instructions without paying to reprocess the conversation." The entry lists the feature for Claude Opus 4.8.